**Q: I assumed Anthropic's news about the Files API, Skills API and user management leaving beta was only for Enterprise accounts. Is that how it was listed?**

Not quite. Anthropic's changelog listed the announcement under two account types: Enterprise and API. The entry, titled "Files API, Skills API, and Enterprise user management are now out of beta," covered all three as newly stable APIs.

Its changes included removing the need for beta headers on requests to `/v1/files` and `/v1/skills` (requests that still send them keep working) and removing the need for the `ce-user-management` header on the Admin API's group and custom role endpoints. Files also gained page-based pagination and an optional expiration.